**After our theme update, the "Sign up with Claude" link turned blue and underlined. Did Anthropic change something?**

*Nobody edited the button's own rules. We only added new link styles for the header menu.*

Look at those new link styles first. The Claude sign-in button and the Linked billing button, both part of the Claude Platform OAuth beta, are `<a>` elements styled by CSS in your page. A rule of your own, such as one for `.nav a`, can override the button's styles, and the button then stops matching its specified picture, colors and sizes. Rewrite your rule so that it skips any element with the `claude-button` class:

```css
.nav a:not(.claude-button) {
  color: blue;
  text-decoration: underline;
}
```

Your menu links keep their look, and the Claude button keeps its design.